**Writing the ticket for the network team**

"Tell us exactly what you need," the network team replies to a developer at a shipping-container leasing company. She plans to run an MCP tunnel for Claude Enterprise, so that Claude can query a fleet tracking server, on a network where outbound traffic passes through a company gateway.

That gateway is an HTTP forward proxy, and her ticket covers three items:

* The address of a forward proxy that allows the tunnel stack's connections to Anthropic.
* A path for the other outbound connections, such as image pulls. Only connections to Anthropic use the forward proxy setting, so these need their own route.
* An entry for the forward proxy's egress address on the organization's IP allowlist. An organization with no IP allowlist skips this item.

All three apply to any install, whether it is new or already running, on Helm or on Docker Compose.